**Worked example: one long job, five places to run it**

Suppose a developer has a connector that supports tasks and wants Claude to run a slow job through it as a background MCP task. In that arrangement, Claude passes the long-running job to an MCP server, carries on working, and receives the result afterward. Task support in the connector is required, and here that requirement is met. The developer is on the Max plan, which, along with Pro and Ultra, has background tasks generally available. What remains is the choice of where to start the job.

*A new chat in the unified Claude experience.* This setting is supported. The MCP tool call can start the task in the background, and Claude picks up the result when it is ready.

*Claude Code on the web.* The same behavior applies, because this is the other setting that the Claude changelog names.

*A project thread.* According to the changelog, background tasks don't work here for now.

*An incognito chat.* This is also on the changelog's list of places where the feature doesn't work for now.

*One of Claude Code's cloud scheduled tasks.* The changelog excludes these for now as well, even though Claude Code on the web supports background tasks.

Of the five options, the developer can use the first two. The changelog introduces the three unsupported places with "including", so there may be others beyond project threads, incognito chats, and cloud scheduled tasks.